**DBHub with the Claude Agent SDK**

DBHub, published as the npm package `@bytebase/dbhub`, is an MCP server that lets an agent built with the Claude Agent SDK query a Postgres database. MCP (Model Context Protocol) is the open standard for connecting agents to external tools and data. With DBHub connected, the prompt can be plain language, such as "How many users signed up last week? Break it down by day." The agent discovers the database schema automatically, writes the SQL and returns the results. DBHub's `execute_sql` tool also runs writes unless its config file sets `readonly = true`.